**Migration note: earlier thinking when moving from Claude Haiku 4.5 to Claude Haiku 5.5**

Changing the model name in a Claude API request can change how much past reasoning stays in context, even when the rest of the request is untouched.

*What differs.* If a request doesn't include the `clear_thinking_20251015` strategy, Claude Haiku 4.5 keeps thinking only for the turn in progress, while Claude Haiku 5.5 keeps all prior thinking. Other model classes have a similar boundary. Claude Opus 4.1 and earlier and Claude Sonnet 4.5 and earlier behave like Haiku 4.5 and earlier. Claude Opus 4.5 and later, Claude Sonnet 4.6 and later, and every Fable and Mythos model behave like Haiku 5.5 and later.

*How much content is involved.* One assistant turn is not necessarily one block. A turn that uses tools might hold several content blocks, and a turn with interleaved thinking might hold several thinking blocks.

*How to take control.* `clear_thinking_20251015` is the thinking block clearing strategy of context editing, a beta feature that requires the header `context-management-2025-06-27`. It manages `thinking` blocks from earlier assistant turns and overrides the model's default. Keeping more blocks maintains reasoning continuity, and clearing more aggressively saves context space.

*When an explicit setting is advised.* An application that sends some traffic to Haiku and some to another class, such as Claude Opus 5, should include the strategy and set its `keep` parameter explicitly instead of depending on what each model does by default.